**Q: We have a huge volume of customer support messages and routine documents, and the budget is tight. Which kind of Claude model does Anthropic suggest for a financial firm with that workload?**

Claude Haiku models. Anthropic's financial services guide to building autonomous AI agents positions them as providing "lightning-fast responses" for high-volume, cost-sensitive applications, and its two examples are customer support and document processing, which is the work you describe. The guide presents Haiku as one of three lines in the Claude family, which it says offers a range of models for different financial services use cases and performance requirements. It assigns complex analytical tasks to Claude Sonnet models and the most demanding reasoning to Claude Opus models.